To change instructions partway through a conversation without losing cached work, a developer on Claude Platform can send the new system instruction as a message and leave the system prompt unedited. Anthropic pairs this with two layout rules. Tool definitions and the system prompt, which are static, go at the front, and the conversation that keeps growing comes after them. Anything volatile, such as a dynamic timestamp or ID, stays out of that prefix. Each of these measures protects Claude's prompt cache.